**Case example: one inside sales rep after Anthropic's Buying Agent launched**

*Setting.* Anthropic runs a Buying Agent, built on Claude Managed Agents, that talks with people who want to buy Claude for their company. It answers their questions, sends some straight to checkout, and passes larger or more complex deals to a human rep. Carl Johnson, a sales development leader at Anthropic, used one rep's experience to illustrate the results in his article of September 30, 2026.

*The rep.* Ojas is one of Anthropic's inside sales reps.

*What he starts with.* According to Johnson, a rep who takes over from the agent does not begin cold. The customer's needs, the information the customer has already been given, and the way Anthropic can best help are all known to the rep when the conversation opens.

*Emails per deal.* Closing a deal used to take Ojas an exchange of about 10 emails. With the agent in place, Johnson reported, it takes about six, which is roughly four fewer per deal.

*Deals won.* Johnson wrote that Ojas had been able to 2.5x his output on closed won deals (deals that ended in a sale) since the Buying Agent launched.

*The stated reason.* Johnson attributed the gain to where Ojas could put his attention. The agent allowed him to focus on "highly educated and ready customers who just needed help getting across the line."

*Reading the numbers.* Both the email counts and the 2.5x multiple describe Ojas individually, offered by Johnson as an example. The email counts are approximate.